Three habits come ahead of coding and one comes after it: study the codebase before changing anything, clear up ambiguous requirements by asking questions, think through the design before implementation starts, and check quality once the feature is built. Together they express the idea that writing code is only part of building a feature. This is the stated philosophy of Anthropic's Feature Development Plugin in the `claude-plugins-official` repository.